**Threads plus threshold compaction plus async tools: what's the rule when a `compaction` block lands mid-call?**

Leave the thread. In the Claude Messages API, when an async tool call is still running at a `compaction` block, send the conversation without `thread`.

Starting a message thread at the block doesn't help: a late result (one sent afterward for an earlier async call) on a thread that starts at a `compaction` block is expected to return a 404 error with the code `thread_not_found`.

A related rule covers your history. With compaction at a token threshold, the messages before a `compaction` block can normally be dropped. If a call was still running at the block, keep them so that the call can still accept results, and keep them even after the call ends.